After a Claude Managed Agents client replaces a live preview with the buffered `agent.message`, nothing else for that `id` arrives on the same connection, so no late text fragment follows the final message. The opening side is bounded as well, because a preview is never announced twice on one connection. For event deltas (beta), each `event_id` gets no more than one `event_start` per stream connection.